While researching apartment listings, Aiko's agent clicks a link that spawns a new browser tab, and she wonders how to report it and where the page address goes. In a `browser_state` block of the Claude API's beta Messages endpoint, the `state_changes` array takes a `tab_opened` item for a tab that the call opened and that is still open at its end. It is not an event log, so a pop-up that opened and closed within the call does not qualify. The item carries only the `tab_id`. The same `tab_id` must appear in the block's `tabs` inventory, where the tab's `title` and `url` live. If the tab was opened during a failed call, Aiko sends no deferred `tab_opened` later; the tab simply appears in the next result's `tabs`.

```json
{"type": "tab_opened", "tab_id": "tab-2"}
```